When more than 80% of a company's enterprise value comes from the terminal value, the discounted cash flow model is probably leaning on it too heavily. That threshold is one of the terminal value warnings in the dcf-model skill of Anthropic's anthropics/financial-services repository. Three other mistakes sit alongside it in the same list: discounting the terminal value over the wrong period, picking the wrong method between perpetuity growth and exit multiple, and using terminal margins that do not fit the steady-state assumptions.